Unpatched vulnerabilities in a legacy system can lead to a cyber breach, or to an outage serious enough to endanger the business. The danger grows if the runtime is unsupported or if fewer and fewer engineers understand the system. Such risks of leaving things as they are belong in any debate over whether to modernize. Reducing risk is often the most important benefit, and cutting cost has not driven most projects, in the experience that Anthropic's forward deployed engineers report in "How to prepare for AI-driven code modernization projects" (September 23, 2026).